**Why a shell command may run unsandboxed on some machines in Claude Desktop**

When shell commands in a Claude Desktop Code session run with no sandbox, the machine itself can be the reason. A Windows device gives that result because Claude Code does not sandbox shell commands there. A Linux device or a Linux SSH host gives that result when it lacks the packages that the sandboxes need, namely `bubblewrap` and `socat`. On macOS, by contrast, the network sandbox and the filesystem sandbox both apply.